**Q: Reading a deployment with `anthropic_beta_deployment`: can I count on `paused_reason` being filled in whenever it's paused, and null the rest of the time?**

A: Yes. In the Anthropic Terraform provider, the read-only `paused_reason` attribute of the `anthropic_beta_deployment` data source explains why a Claude Managed Agents deployment is paused. It is non-null exactly when `status` is `paused` and null otherwise. Since `status` has only two values, `active` and `paused`, an `active` deployment always has a null `paused_reason`. That includes archived deployments, which report `active` with `archived_at` set. `paused_reason` is a nested attribute rather than a plain string.